A Windows user may be asked more than once for a one-time code, push approval, or security key touch while Claude Desktop makes a single SSH connection. The host requests these at each sign-in, and the device signs in several times per connection. Typed passwords and key passphrases are handled differently, because the app reuses them for the remaining sign-ins of that same connection. This is how prompts work when the connection goes through the OpenSSH client.